Priya, a warehouse shift supervisor, has a JPEG photo of her father's curry recipe saved on her laptop. She has started typing a description of the card into a chat with Claude because she doesn't know how to show it the picture.

She can skip the typing and upload the file. Claude offers two ways to do it. The first is to click the (+) button in the chat bar, browse through her files and pick the JPEG. The second is to drag the file and drop it into the chat box area. Claude supports various upload formats, and either route gives it the actual recipe card, so it can read the handwriting directly while she uses the message to say what she wants made from it.